A HIPAA organization that wants Claude Science (beta) has to accept an irreversible change if it hasn't made it already. The change takes away Claude Tag, Claude Code Review, Claude Security and some other features, and it ends any zero data retention for Claude Code. It is called the unified HIPAA configuration, and the Primary Owner applies it after members have backed up their Cowork and Claude Code work. Organizations that have zero data retention start by asking their Anthropic account team for it. Claude Science remains outside the organization's Business Associate Agreement.